**Q: What is Chronograph, and why does it show up among Anthropic's customer stories?**

Chronograph is a portfolio monitoring and analytics platform built for institutional private equity investors. It appears among Anthropic's customer stories because it uses Claude Enterprise across its whole team. Anthropic's case study classifies it as a medium-sized financial services company based in North America, with more than 150 employees. According to that case study, Chronograph supports more than $4 trillion in client capital, and its clients include a majority of the largest General Partners and Limited Partners globally. The $4 trillion figure refers to client capital that Chronograph's platform supports.